A newly hired music teacher tries to register a personal Claude account with his district email address, and the signup won't go through. His district has set up Claude for Teachers and verified its email domain. Once that verification is done, district email addresses can no longer be used to create new personal Claude accounts.

He doesn't need to make an account of his own. In a school or district setup of Claude for Teachers, teachers belong to a Claude Enterprise organization owned and managed by the district. The way in is single sign-on: he signs in with his district login.

Inside that organization, the K-12 terms his district accepted for everyone govern his use of Claude.